Newly moved from elementary school to seventh-grade science, a teacher wants a lesson outline suited to older students who can work with numbers and argue from data. The science reference of Anthropic's `k12-lesson-plan-creation` skill, part of Claude for Teachers, describes grades 6–8 as integrated, quantitative and built on formal argumentation. It lays out six phases:

1. Launch Phenomenon, 5–10 min
2. Investigation, 20–25 min
3. Argumentation Discussion, 15 min
4. Claim-Evidence-Reasoning Explanation, 10 min
5. Model Revision, 5–10 min
6. Formative Check, 5 min

Compared with the skill's grades 3–5 structure, the Investigation is longer (20–25 minutes rather than 15–20), an Argumentation Discussion takes the place of the Sensemaking Discussion, and a Formative Check closes the lesson in place of the Exit Ticket.